**Q: I'm new to content marketing and keep seeing "content gap analysis" in the brief that `/competitive-brief` produces. What is it supposed to tell me?**

It compares your content with what your competitors publish. In the brief defined by the competitive-brief skill, from the marketing plugin in Anthropic's knowledge-work-plugins repository, Content Gap Analysis is the fourth part and covers three things. First are topics your competitors cover that you do not, or vice versa, so the comparison runs in both directions. Second are content formats they use that you could adopt. Third are the keywords or themes competitors own, set against the opportunities they have missed. It follows the Messaging Comparison Matrix and comes before Opportunities.